**`.status` on a retrieved session**

`client.beta.sessions.retrieve(session.id)` fetches a Claude Managed Agents (beta) session in the Python SDK, and the `.status` attribute of the result reports its state.

```python
retrieved = client.beta.sessions.retrieve(session.id)
print(f"Status: {retrieved.status}")
```

The value is useful before cleanup. A session whose status is `running`, meaning that the agent is actively executing, can be neither archived nor deleted. An `idle` result clears that obstacle, although an open workflow run might still cause a 400 error.